A real-estate research startup slices every large market graph into a fixed grid of tiles before sending it to Claude Sonnet 5.5. Legends get separated from their lines, and the developer would rather let the model decide which region to look at, but doesn't want to design that mechanism from nothing.

Claude Sonnet 5.5 reads dense charts and technical drawings markedly more accurately when it has a way to crop, zoom or run code on the image. A working tool definition for cropping is available in the crop tool recipe of the Claude cookbook:

https://platform.claude.com/cookbook/multimodal-crop-tool

The developer can start from that definition and offer the tool alongside the full image. On charts such as these market graphs, tools help at every effort level. If the startup later adds technical drawings, tools help there only at `high` effort and above.